**Keeping district email addresses off personal Claude accounts**

When a US K-12 district wants to stop staff from creating personal Claude accounts with their district email addresses, its Claude for Teachers organization offers a way. Admins can verify the district's email domains, which takes access to the domain's DNS records, and then block personal accounts on those domains. The setting that does the blocking is named Restrict organization creation. Both domain verification and the block belong to the standard Claude Enterprise admin controls in Organization settings.